A warehouse controller preparing a budget needs two numbers for a proposed inventory system: what it costs in the first year and what it costs over a longer stretch.

The output template of the `/vendor-review` skill, in the Operations plugin from Anthropic's anthropics/knowledge-work-plugins repository, has a cost table that gives both:

```markdown
| Component | Annual Cost | Notes |
|---|---|---|
| License/subscription | $[X] | [Per seat, flat, usage-based] |
| Implementation | $[X] | [One-time] |
| Support/maintenance | $[X] | [Included or add-on] |
| **Total Year 1** | **$[X]** | |
| **Total 3-Year** | **$[X]** | |
```

Three rows hold the components. The notes column records whether the license is priced per seat, flat or by usage, marks implementation as one-time, and says whether support is included or an add-on. The last two rows total Year 1 and the 3-year cost, which are the figures the controller is after.